**Once the pull request is up, am I on my own for failing checks? I figured Claude Code Desktop's job ended at the code changes.**

Its job continues past that point. In Claude Code Desktop, which is the Code tab of the Claude desktop app, Claude Code monitors CI check results after a pull request is opened. CI checks are the continuous integration checks that run against the PR. When they fail, Claude Code can automatically fix the failures.

Review comes earlier in the flow: before committing, you can open the diff view from the `+12 -1` style indicator or enter `/code-review` in the prompt box. Tracking of check results applies after the PR is open.